Every breakout in Anthropic's agent-sdk-workshop repository, that is, every agent scenario built for attendees, needs three files: `config.py`, `run.py` and `README.md`. An author creating a new one gets all three at once, along with an empty `data/` directory, from a single recursive copy into `02-breakouts/`. For a breakout called `my-agent`, the command copies the template kept at `extend/_template`:

```bash
cp -r extend/_template 02-breakouts/my-agent
```